**The in-frame sign-in form for embedded sites**

An in-frame sign-in form is a login page shown inside the `<iframe>` where an MCP App embeds your website in Claude. It is the alternative to the token flow, in which a server tool returns a short-lived, single-use token that the view passes to the site. With the form, no token passes through a tool. The option is available only if your sign-in pages can be framed. A site that restricts framing does so by allowing `https://claude.ai` and the connector's sandbox host in `frame-ancestors`.